**Three things to rule out when cosign finds no signature**

An old cosign, a wrong address or a mismatched digest should each be excluded before you escalate a signature failure on a Claude Enterprise MCP tunnel chart or image. Confirm that cosign is at least version 3, that you point at the public `us-docker.pkg.dev` address, and that the digest agrees with the published releases, then repeat the verification. A `no signatures found` result that survives these checks goes to your Anthropic account team, as does any error other than `tuf refresh failed`. Don't install or run the artifact while it fails.